**Two things about Claude's toolset classes: can I reassign the URL policy on a live instance, and is it spelled the same in TypeScript?**

No to both. Options on the beta browser and computer toolset classes are set at construction and can't be changed afterward, so decide them before you build the instance. Each option means the same thing in the Python and TypeScript SDKs, but four of the six names differ:

| Python | TypeScript |
| --- | --- |
| `configs` | `configs` |
| `confirm` | `confirm` |
| `url_policy` | `urlPolicy` |
| `file_policy` | `filePolicy` |
| `tool_configs` | `toolConfigs` |
| the `_browser_state` method | `browserState` |

The browser class takes every row. The computer class takes only `configs`, `confirm` and `tool_configs` (`toolConfigs`).